**Q: I have our Claude API usage and cost reports. Shouldn't cost per task be in there somewhere?**

The reports give you half of the calculation. A baseline cost per task is dollars divided by tasks, and the usage and cost reports supply the dollars. They do not supply the per-task denominator. That count has to come from the project's owner or from the application's own logs. Keep the calculation separate for each traffic class, such as an interactive path versus a nightly job, because a blended figure means nothing. This route is free, which is why history is the first place the `/claude-api cost-optimize` workflow looks for a baseline.